A freelancer building a fitness studio's class page wants his code to react when something happens in the embedded call, and to stop reacting once the visitor closes that panel.

His page uses the Zoom Meeting SDK Web Component View, where `ZoomMtgEmbedded.createClient()` returns a client for a meeting embedded in a container. According to the Component View skill in the partner-built Zoom plugin (anthropics/knowledge-work-plugins), the client handles events with a pair of methods. `on()` subscribes and `off()` unsubscribes, and both take the event name and the callback.

```javascript
// Subscribe
client.on('event-name', callback);

// Unsubscribe
client.off('event-name', callback);
```

He replaces `'event-name'` with a real event such as `'connection-change'` or `'user-added'`. Since `off()` also takes the callback, he defines it as a named function; the skill's React example passes the same named handler to both calls.